**Q: My understanding is that queries from Claude's AWS Web Search plugin stay within AWS and aren't forwarded to an outside search engine. Have I got that right?**

Yes, that matches the plugin's listing in the Claude marketplace. The listing says that queries are "served inside AWS rather than sent to a third-party search engine." It also describes the route: searches made with AWS Web Search run through an AgentCore Gateway, and that gateway is in your own AWS account. The underlying service is Web Search on Amazon Bedrock AgentCore, and the results come from an Amazon-operated web index.